A browser-based music sequencer lets Claude Opus 5.5 compose drum patterns by calling a function, and each beat should light up on the grid as the arguments arrive. The tool is marked `strict: true`, so its schema is enforced. While reading Streaming messages and Fine-grained tool streaming, the developer spots notes about strict tool inputs and begins shaping the parser around them.

Those notes are for a different group of models. In both guides, the remarks on strict tool inputs describe only models later than Claude 5.5. Claude Opus 5.5 belongs with Claude Mythos Preview and the models numbered 5.5 or lower, so the sequencer's parser shouldn't depend on them. They become relevant if the app later names a newer model in `model`. Whichever model is used, the Strict tool use warning about when to run tool calls still applies.